You have a key starting with `sk-ant-api03-` from the Claude Console page https://platform.claude.com/keys/api-keys and want `ant`, the Claude Platform command-line tool, to use it. First check how the key is scoped. If it is a personal or service account key scoped to the organization, each command also needs a workspace, and the value has to be a `wrkspc_...` ID. The key itself goes into an environment variable that the CLI reads, `ANTHROPIC_API_KEY`:

```bash
export ANTHROPIC_API_KEY=sk-ant-api03-...
```